After upgrading a long-neglected Java reporting service, Henrik learns that the Claude models it calls are marked as deprecated in the SDK. Part of the service uses Opus 4 and part uses Claude Opus 4.1, and his manager asks when this changed.

The Anthropic Java SDK recorded these deprecations in two releases. Version 2.25.0, dated 2026-04-14, marked Sonnet and Opus 4 as deprecated. Version 2.37.0, dated 2026-06-05, marked Claude Opus 4.1 as deprecated. A jump from 2.24.0 or earlier to 2.37.0 or later crosses both changes, which is why Henrik met them together.

His task is to find each place that names one of those models and plan a replacement. The same SDK added claude-opus-4-7 in 2.26.0 (2026-04-16) and support for claude-opus-4-8 in 2.35.0 (2026-05-28), so both are already present in his upgraded version.